An integration that Dmitri looks after stopped authenticating over the weekend, and no one on the team remembers touching its credentials. Before issuing new ones, he checks the activity feed of Anthropic's Compliance API, which records changes to keys and organization services. For scoped API keys, `scoped_api_key_updated` means the key was renamed or its activation state changed, and `scoped_api_key_deleted` means it was deleted. For org services, `service_created` is logged when a service is explicitly created and `service_deleted` when it is deleted. A new org service key is `service_key_created`, and a revoked one is `service_key_revoked`.

```
GET /v1/compliance/activities?activity_types[]=scoped_api_key_updated&activity_types[]=scoped_api_key_deleted&activity_types[]=service_key_revoked&activity_types[]=service_deleted
```

Because `scoped_api_key_updated` also covers a simple rename, Dmitri does not read the type alone as proof that the key was switched off.